Managing skills from Python involves two paths. On `/v1/skills`, a POST makes a new `Skill` and a GET returns a `SyncPageCursor[Skill]` listing. On `/v1/skills/{skill_id}`, a GET returns one `Skill` and a DELETE returns a `DeletedSkill`. The Anthropic Python SDK exposes these four operations, in that order, as `create`, `list`, `retrieve` and `delete` on `client.skills`.

```python
client.skills.create(**params)    # POST /v1/skills
client.skills.list(**params)      # GET /v1/skills
client.skills.retrieve(skill_id)  # GET /v1/skills/{skill_id}
client.skills.delete(skill_id)    # DELETE /v1/skills/{skill_id}
```